**The backup finished, but the user saw no summary**

An agent using async tools on the Claude Messages API has a backup and a restore check in progress. The backup's result arrives, Claude summarizes it, and Claude then calls `wait` for the restore check. The summary is text before a tool call, and some models can return such text inside a `thinking` block and not a `text` block. On those models the application finds that block empty while `thinking.display` is at its default.